**Which identity should our build system use when it runs `ant apply`? We have several Claude workspaces and I'm unsure whether any of them will do.**

Only one will. The lockfile, `claude-lock.json`, records the organization and workspace where your Claude API resources live, and `ant apply` refuses credentials that resolve to any other organization or workspace. Pick an identity that reaches exactly the pair written in that file.

For the authentication method, use Workload Identity Federation rather than a stored API key. In GitHub Actions, that means the job fetches its own OIDC identity token and exchanges it through a federation rule tied to a service account. If an apply is refused because of its credentials, compare the organization and workspace they resolve to with the ones in the lockfile.